**Q: How do I run the Claude Customer Support Agent locally?**

The Claude Customer Support Agent quickstart from anthropics/claude-quickstarts takes five steps. Clone the repository first, then install the dependencies:

```
npm install
```

Next, set up the environment variables, which go in a `.env.local` file and cover your Claude API key and AWS credentials. Start the development server after that:

```
npm run dev
```

Finally, open http://localhost:3000 in a browser to see the customer support chat interface. The install step requires Node.js 20 or later.